Access to fast mode on Claude Opus 5 is arranged through your account manager, whom you contact before using the feature. Fast mode is an inference configuration that raises output tokens per second by up to 2.5x at premium pricing. On Claude Opus 5 it has research preview status and is listed on a single platform, the Claude API, where it covers both the Messages API and Managed Agents. Neither Google Cloud platform and neither Microsoft Foundry hosting option lists Claude Opus 5 for fast mode.